PR Steward is an agent whose job is to work on a team's open GitHub pull requests. Each pull request that it takes on is handled in a cloud session. When PR Steward acts on GitHub, it does so under the identity of the Claude GitHub App. GitHub Enterprise Server is the exception: there, PR Steward acts as the app that the organization created.